**Q: First week operating self-hosted Claude Managed Agents behind a model gateway. Sessions start, but not one turn succeeds. Where would an experienced operator look first?**

Start with two values: the address of the model gateway and the credential that your server uses for it. The model gateway is the service that your server's model calls pass through, and those two values are the first check when all turns fail.

After that, open the gateway's own log. If it shows the gateway refusing part of the request, change the gateway so that it meets the model gateway requirements for self-hosted Claude Managed Agents. One refusal has its own workaround: a gateway that rejects streamed calls fails every turn while streaming is on, and if you can't make it accept them, you can turn off streaming.